`analyze-history` is a skill in the Timebase Historian plugin, which is listed in the Claude marketplace. It reads and analyzes process history held in the Timebase Historian, a time series historian for industrial data. According to the listing, its analyses include trends, averages, minimum and maximum, totals of running or stopped time, when something changed, and comparisons between tags or between periods. A tag here is a named item in the Historian that has units and time-series values.